# How Claude loads connector tools

A connector links Claude to an outside app or service, such as a calendar or an issue tracker. What it hands Claude is a set of tools, meaning the actions Claude can take in that service. Searching your calendar is one such tool. Tools can occupy room in a chat, and the space they can take up grows as you turn on more connectors.

On claude.ai and in the Claude desktop app, one menu records when you'd like Claude to load those tools. It is called **Connectors in new chats**, and it sits under **Settings > Capabilities** (claude.ai/settings/capabilities). Leaving it on the default is fine. The menu offers two options.

**Only when a chat needs them.** Claude waits until a request calls for a tool and then searches for it. Your messages and files get more of the chat's room. The cost is that Claude may take an extra step before it acts.

**At the start of every chat.** In some chats, this lets Claude use a tool without searching for it first. It is not a guarantee, because in other chats Claude still searches for a connector's tools. Any tools that are loaded reduce the room left for your messages and files.

The two options trade the same two things in opposite directions. The first favors room for your own content and accepts a possible search. The second can spare Claude the search in some chats and accepts that loaded tools take up part of the chat.